**Do you lose access the moment you cancel Claude?**

A graduate student named Tunde has two weeks of thesis revisions left and relies on Claude Max for them. He wants to stop paying afterward, but he keeps putting it off and has a sticky note on his monitor, because he fears being cut off mid-chapter.

He can throw the note away and cancel today. When a Claude Pro, Max, or Ultra subscription is cancelled, the cancellation takes effect at the end of the current billing period, and he can keep using his paid plan until then. What he should check is whether his billing period covers the two weeks he needs. He cancels from the platform where he signed up, and he does so at least 24 hours before the next billing date so that he isn't charged for another period.